`ANTHROPIC_BASE_URL` and other gateway endpoint variables stopped being inherited by Claude Code background sessions from the supervisor's launch shell in v2.1.174. The supervisor starts and restarts the processes of sessions shown in the research-preview agent view. In that release it also began supplying a fresh credential snapshot to pre-warmed workers, which fixed spurious `Could not resolve authentication method` errors. From v2.1.203, a gateway `ANTHROPIC_BASE_URL` exported in the dispatching shell reached sessions dispatched from it into that same directory when the supervisor shared that gateway environment.